**Q: New to the terminal version of Claude Code. Do I have to set up my claude.ai skills and plugins all over again?**

Not if the terminal session is signed in with the same claude.ai account. Claude Code 2.1.275 (September 17, 2026) added syncing, which brings the skills and plugins enabled on your claude.ai account into terminal sessions that use that account.

Syncing is something you opt out of, and there are two separate settings for doing so. To stop skills from syncing, set:

```
syncClaudeAiSkills: false
```

For plugins, the equivalent is:

```
syncClaudeAiPlugins: false
```